**Our Claude coding agent solved a case suspiciously fast on its second repetition. Both reps use the same repo checkout. Could that be connected?**

It could. A reused checkout may hold files and git history from the first attempt, and an agent can read those as hints. Leftover database rows, env vars and cached results carry state across trials in the same way. Besides handing out hints, shared state lets one case's side effects leak into another case's score and makes results depend on the order in which trials run. Give every (case, rep), meaning each repetition of each case, its own fresh environment with nothing left from a previous trial. A new environment per case isn't enough if the reps within it share state.